Before a sprint, the lead developer of a veterinary clinic's C# front-desk assistant lists the Claude capabilities the team wants and needs to know which `using` line each file gets. The Claude API C# SDK has two call paths, and each feature belongs to one of them.

The non-beta path, `client.Messages.*` with `Anthropic.Models.Messages` types, covers user profiles, Agent Skills, cache diagnostics, the memory tool, programmatic tool calling, tool search, web search, vision, citations, search results, mid-conversation system messages, and request and response headers.

The beta path, `client.Beta.Messages.*` with `Anthropic.Models.Beta.Messages` types, serves the advisor tool, context editing and task budgets.

The choice matters because both namespaces define a class named `MessageCreateParams`, and the one used has to match the client path being called. A file that sends pet photos with vision imports the non-beta namespace, while a file that sets a task budget imports the beta one.